Law students who need to memorize black-letter rules can have cards built for them and then be quizzed on those cards, grading their own answers as they go. Progress is kept in Leitner-style buckets (stages that a card climbs or drops through), and every subject gets its own markdown storage. The tool that does this is the flashcards skill, run as `/law-student:flashcards`, in the law-student plugin that Anthropic publishes on GitHub in anthropics/claude-for-legal.